A mobile developer reloads his VS Code window and lands in a fresh, empty chat rather than the debugging conversation he was in. A notice from the Claude Code VS Code extension contains the words `was not reopened`, and he wonders whether he must rebuild all that context from memory.

He doesn't have to. A `was not reopened` notice after a reload means the conversation failed to finish opening twice in a row, so the extension opened a new chat in its place. The original conversation is unchanged.

To make another attempt at loading it, he clicks **Open it anyway**, which tries to open the same conversation again.